**What goes in `Diagnostics` on the very first turn?**

*Go SDK, cache diagnostics. There's no previous message yet, so I'm passing `anthropic.DiagnosticsParam{}`. Fine?*

That won't work, because an empty `anthropic.DiagnosticsParam{}` sends nothing at all. Cache diagnostics for Claude API prompt caching need `Diagnostics` on every turn, so the first request has to state outright that the previous message ID is null. The Anthropic Go SDK's `param` package provides the explicit null:

```go
import "github.com/anthropics/anthropic-sdk-go/v2/packages/param"
```

Then set this field on the first request:

```go
Diagnostics: anthropic.DiagnosticsParam{PreviousMessageID: param.Null[string]()},
```

On later turns, replace `param.Null[string]()` with `anthropic.String(previous.ID)`, where `previous` is the prior message.